**Managed settings keys: two gaps for Claude Code gateway sessions**

Managed settings keys can restrict features in Claude Code sessions that run through an LLM gateway, which aren't eligible for the HIPAA configuration, but the keys leave gaps compared with that configuration. One example is cloud sessions: no managed key turns them off. Another is Anthropic credentials in child processes. The HIPAA configuration removes those credentials from the processes that Claude Code starts, and no settings key does only that. These are two examples of what the keys don't cover, not a complete list.